Who covers the cost of a nightly bulk run? That question came up at a company selling a news monitoring dashboard. Its clients already pay for live chat with Claude through their own Claude organizations, and the pricing plan assumed that the overnight article classification job could be charged the same way.

It can't. The clients pay through Linked billing, a beta feature of Claude Platform OAuth, and Message Batches can't bill a linked customer. The app should send every request in a message batch as one it pays for itself, with `bill_to` set to `self` or with no `billing_policy` field. Anthropic bills those requests to the company's organization in the normal way, so the overnight job belongs in the company's own budget.

An organization that Anthropic has limited to billing customers can't use Message Batches at all.